Duplicate agents are piling up in a furniture maker's workspace: `cut-list-us`, `cut-list-global`, `cut-list-default`. They differ only in where model requests are served, and each was created for a single trial run.

Claude Managed Agents handles this with one agent and a `model` override passed when the session is created. The override replaces the agent's `model` object for that session only, including `inference_geo`, the geography pin. If the agent is pinned to `"us"`, this override gives one session a different pin:

```json
{"id": "claude-opus-5-6", "inference_geo": "global"}
```

This one removes the pin, so requests follow the workspace default:

```json
{"id": "claude-opus-5-6"}
```

The choice must be made at creation, because the pin can't change mid-session. It is still validated against the workspace's `allowed_inference_geos`. The agent's `effort` isn't carried into an override either, so include it there if a specific level matters.